# Why a Claude API cost pass rejects most of its candidates

The list of ways to lower Claude API spend is long, but any single workload can use only a few of them. The worked example in Anthropic's cookbook shows the pattern. Its tool schemas were too small for tool search to help, its loops ended too soon for context editing or compaction, and it had no numeric work to hand to code execution. The levers that came closest on cost each gave back a correct answer. A cost profile, the account of where a workload's spend goes, comes first so that optimization is not blind.

The near misses in that example illustrate the acceptance rule. Spend is judged as cost per completed task, with pass rate read alongside it. When a change lowers the bill and lowers accuracy too, it does not count as an optimization: it gets reverted, and the reason goes on record.

Rejection needs evidence as much as acceptance does. One case flipping between pass and fail is no ground for keeping a lever or for dropping it, so trials are repeated until the result stands clear of the noise. A small project eval supports these per-lever calls provided the trials are repeated. The production cutover is held to a larger published standard of around fifty cases and five or more trials for each configuration.

Candidates are ranked by expected savings, and that ranking governs which ones earn a trial and how the eval budget is divided. The order of application is fixed separately. Free wins, which reduce cost without reducing quality (prompt caching and token hygiene among them), are applied first, effort and budgets follow, and model choice closes the sequence.